**Set Up Slack Channel as a partial update**

Set Up Slack Channel doesn't reject a channel that already has a Claude Tag settings record. It applies whichever settings the request carries, leaves the other settings as they were, and returns the channel. The status is `200`, the same code that a new setup produces. This behavior is part of the Claude Tag API, which is in beta and available to Claude Enterprise organizations only.